**The new CA is live, but the old one stays until the test passes**

Suppose your Claude Enterprise MCP tunnel runs on a certificate authority (CA) and key that you supplied, and every install now serves a certificate from the replacement CA. The old CA must remain active for one more check: a tool call through the tunnel. A pass is the signal to give the recorded old fingerprint to an Owner (Owner or Primary Owner), who revokes the matching CA under **Certificates**. Going earlier is risky, because requests fail immediately wherever a revoked CA is still in use.